**Adding to and querying every index through one object**

A hybrid retrieval-augmented generation (RAG) pipeline needs each document stored in all of its indexes and each query run against all of them. Three short Python methods cover this. Taking `*indexes` lets the constructor accept multiple indexes, a loop distributes new documents, and a list comprehension collects results, with defaults of `k=1` and `k_rrf=60`.

```python
def __init__(self, *indexes):
    self._indexes = list(indexes)

def add_document(self, document):
    for index in self._indexes:
        index.add_document(document)

def search(self, query_text, k=1, k_rrf=60):
    all_results = [index.search(query_text, k) for index in self._indexes]
    # ... merge logic here ...
```

Reciprocal rank fusion then merges `all_results` by rank. These methods form the `Retriever` class in Claude Academy's course on Claude with Google Cloud's Vertex AI.